**The `spring.ai.mcp.client` block in `application.yml`**

`spring.ai.mcp.client` is the property group that configures the Model Context Protocol (MCP) client in the Java Spring AI chatbot example. Placed in `application.yml`, it activates `spring-ai-starter-mcp-client`, which creates one or more `McpClient`s from the server configuration provided. The neighbouring `spring.ai.anthropic.api-key` property takes its value from `ANTHROPIC_API_KEY`.

```yml
spring:
  ai:
    mcp:
      client:
        enabled: true
        name: brave-search-client
        version: 1.0.0
        type: SYNC
        request-timeout: 20s
        stdio:
          servers-configuration: classpath:/mcp-servers-config.json
        toolcallback:
          enabled: true
    anthropic:
      api-key: ${ANTHROPIC_API_KEY}
```